# Worked example: sorting a team's Claude Code plugin marketplaces

A reviewer has to classify four marketplaces before a team may install Claude Code plugins from them: `claude-for-legal`, `agent-skills`, `healthcare`, and one that the team's own platform group publishes. A marketplace is the catalog from which Claude Code fetches plugins, and its name puts it in one of three tiers: official, community, or third-party.

The reviewer starts with the official names. Five begin with `claude-code-`, `claude-plugins-`, or `claude-tag-`, or end in `-work-plugins`: `claude-code-marketplace`, `claude-code-plugins`, `claude-plugins-official`, `claude-tag-plugins`, and `knowledge-work-plugins`. Three begin with `anthropic-`: `anthropic-marketplace`, `anthropic-plugins`, and `anthropic-agent-skills`. The remaining six are `agent-skills`, `first-party-plugins`, `life-sciences`, `claude-for-legal`, `claude-for-financial-services`, and `financial-services-plugins`. The match is on the exact name. `claude-plugins-community`, for instance, looks similar but belongs to the community tier.

| Marketplace | Tier | Reason |
| :- | :- | :- |
| `claude-for-legal` | Official | The name is on the official list. |
| `agent-skills` | Official | The name is on the official list. |
| `healthcare` | Community | It is one of the community names. |
| The platform group's marketplace | Third-party | The name is on neither list. |

The last row surprises the team, but a marketplace published by a coworker or by one's own organization is third-party. Claude Code accepts the official and community names for marketplaces sourced from `github.com/anthropics/` repositories.

All four rows get the same next step, which is a review of each plugin before anyone installs it. Whatever the tier, an installed plugin can run arbitrary code on a developer's machine under that developer's user privileges.